**Q: I've been treating the brevity guidance in `k12-lesson-plan-creation` as a loose style suggestion, and I thought a few emoji in the JSON would be fine. Is that OK?**

Neither holds. The skill, from Anthropic's anthropics/k12-teacher-skills repository, tells Claude to keep the writing in `lesson.json` tight and to put no emoji in JSON content. What a canvas page adds around that content is left to the canvas. The content rules in `references/output.md` apply to `lesson.json` in full, and the brevity rules in that file are hard requirements for every text field, with no field exempt.